A homeowner chatting with a renovation estimator adds "make the countertop quartz instead" while Claude's last response still has an MCP connector call with no result. The developer's loop appends every chat line to the next `user` message, next to the tool results.

The Claude Messages API doesn't allow text there. In a conversation with async tools, which let a tool call keep running and deliver its result later, the `user` message can contain only `tool_result` blocks while any of these is unfinished:

* a server tool call
* an MCP connector call
* a run of Claude's code from programmatic tool calling

The app therefore needs a small queue. It stores the countertop request, sends only tool results, and inspects each new response. Once a response leaves none of those three kinds of work unfinished, the stored text can go out in a `user` message.